An application that shows users a "request declined" notice needs a dependable test for when to display it. For Claude Managed Agents, that test is a logical OR across two values. A refusal, meaning a decline by a safety classifier, may be marked in one place, so the turn counts as refused as soon as one value matches `refusal`. The two places to look are `stop_reason.type` and `stop_details.type`. In TypeScript, optional chaining covers the case where `stop_details` is `null`:

```typescript
function showDeclinedNotice(
  stop_reason: { type: string },
  stop_details: { type: string } | null,
): boolean {
  return stop_reason.type === "refusal" || stop_details?.type === "refusal";
}
```